No separate authoring format has to be learned for skills kept in GitHub. Claude Managed Agents (beta) can discover skills in a mounted repository's root `.claude/skills` directory, and it can use custom skills uploaded to the workspace and attached through the agent's `skills` array. The delivery differs, since repository skills need neither an upload nor an array entry, but both kinds use the same `SKILL.md` format.